**Agents, background work and the prompt cache in Claude Code**

Claude Code can hand work to other agents, and two questions follow each time: what the new agent already knows, and whether it runs in the background. Two releases in August 2026 changed the defaults.

*What a subagent inherits.* Claude Code 2.1.232 (August 13, 2026) turned subagent forking on by default. A forked subagent is one spawned with this type:

```
subagent_type: "fork"
```

It inherits the full conversation and the prompt cache of the session that spawned it.

*Where agents run.* The same release made agent spawns in interactive sessions run in the background by default. The rule covered non-teammate spawns only, so agent-team teammates fell outside it. The `/code-review` command was brought into line as well. At high, xhigh and max effort it began running in a background agent, as the other effort levels already did.

*How sibling agents share a prefix.* A workflow fan-out launches several sibling agents, and their prompts may begin with the same prefix. Claude Code 2.1.229 (August 12, 2026) began staggering such same-prefix siblings, so that the later agents read the cached prompt prefix instead of paying for it again. An environment variable set to zero disables the stagger:

```
CLAUDE_CODE_WORKFLOW_PREFIX_STAGGER_MS=0
```

Forking and staggering both involve the prompt cache, in different situations. A fork inherits the cache together with the conversation, while the stagger spaces out the siblings of a fan-out so that later ones find the prefix already cached.